**Suppose two workers both call `memories.create` for the same path, one after the other. Does the second write win?**

No, the first document stays. In Claude Managed Agents, `memories.create` (`POST /v1/memory_stores/{memory_store_id}/memories`) adds a text document to a memory store at a given `path`, and it refuses a path that is already occupied. The second worker gets HTTP `409` with `memory_path_conflict_error`.

That error includes `conflicting_memory_id`, the ID of the memory that holds the path. If the second worker's text should replace the first, use that ID for an update:

```http
POST /v1/memory_stores/{memory_store_id}/memories/{conflicting_memory_id}
anthropic-beta: agent-memory-2026-07-22

{"content": "<replacement text>"}
```

The memory store API is in beta, and the SDK sets the `agent-memory-2026-07-22` header for `client.beta.memory_stores.*` calls.